**My "reasoning" panel is sometimes blank on successful Claude API calls. What should the code do?**

*I'm new to thinking. I show the summary in a collapsible panel and filter blank blocks out of my chat history.*

Hide the panel, but keep the block. A thinking block's `thinking` field holds the summary when `display` is `"summarized"`, and that summary can be missing even when a response ends normally. Your code should always accept an empty string there. The block's `signature` holds the full thinking in encrypted form, so a signed block with no summary is valid and goes back to the API as usual.

```python
# content: the response's content blocks, as dicts
for block in content:
    if block["type"] == "thinking" and block["thinking"]:
        print(block["thinking"])

messages.append({"role": "assistant", "content": content})  # unchanged
```

The Python above skips display only. The history keeps every block.